Product managers heading into roadmap review want to know which customer feedback confirms planned work and which exposes gaps. Claude Cowork can make that split while it writes the one-page Voice of Customer brief, provided the prompt asks for a comparison with the current plan. The way to ask is to have each theme marked as either matching a Linear roadmap item or being net-new.